**One system card, two models**

The joint system card at https://www.anthropic.com/claude-fable-5-1-mythos-5-1-system-card reports Anthropic's safety evaluations for both Claude Mythos 5.1 and Claude Fable 5.1, and its URL names both of them. The pair are closely tied: Claude Mythos 5.1 is the same model as Claude Fable 5.1, with identical specifications and pricing, but only organizations verified through Anthropic's verification programs, such as the Cyber Verification Program, can use it. Readers interested in Claude Mythos 5.1 therefore open the card that it shares with Claude Fable 5.1.